An MCP server's address, as read from a Claude Managed Agents agent in Terraform, is a String that the Anthropic provider marks Sensitive. It is stored as `url` next to a String `name`, and both live inside a nested attribute that is itself called `url`. One such nested attribute appears in each entry of the `mcp_servers` list on the `anthropic_beta_agent` data source.

```hcl
output "first_mcp_server_url" {
  value     = data.anthropic_beta_agent.example.mcp_servers[0].url.url
  sensitive = true
}
```